**Q: I thought MCP was just a spec document. Is there more to it than that?**

Yes. The Model Context Protocol (MCP) includes four projects, and the specification is only one of them:

1. The MCP Specification outlines the implementation requirements for clients and servers.
2. The MCP SDKs implement MCP in different programming languages.
3. The MCP development tools, including the MCP Inspector, are for developing MCP servers and clients.
4. The MCP Reference Server Implementations are reference implementations of MCP servers, hosted at github.com/modelcontextprotocol/servers.

So if you want to know what a client or server is required to do, read the specification. If you want to see a reference implementation of a server, such as the filesystem server, look in the servers repository.